**When the conversation itself ends a message thread**

Some `thread_not_found` errors come from what a conversation contains. On a message thread (Claude Messages API, beta header `message-threads-2026-08-12`), the server holds the conversation and a continue request appends new messages to it. The append fails with a 404 if the previous turn can't be continued or the new messages don't fit what is stored.

*The previous turn.* The API can serve a response and not store it, as with a response whose final tool call was cut off by `max_tokens`. A response from a fallback model can't be continued either, nor can one that contains a `compaction` block. Timing has the same effect: the thread may have expired, or the response may still be generating.

*The new messages.* Picture a text-only debugging session in which the user pastes a screenshot on turn nine. The first image in a conversation that had none can return `thread_not_found`. New messages that contain a `compaction` block with a summary also cause it.

*Async tool results.* With async tools, a `tool_result` block with `status: "running"`, or a later `tool_result` block for such a call, can be rejected on a continue request. A create request accepts every result that a request without `thread` accepts, so include these blocks when you resend the full conversation with `system` and `tools` and `"thread": {"type": "create"}`. Another such block in a later request can bring the error back, even directly after that replay, and this doesn't always mean that the API failed to store the conversation.

The error body gives no reason in any of these cases. Check that `error.details.error_code` is `thread_not_found`, since an unknown model also returns 404.